**Creating the Kubernetes file store bucket**

The file store bucket is the first thing to create when you turn on the Files API (preview) for self-hosted Claude Managed Agents on Kubernetes. It has to meet these conditions:

* It's private.
* It holds nothing else.
* It has no rules that delete, archive, or lock objects.
* On AWS, it's in the same account as your server's identity.